**Q: What do maintainers of Anthropic's C# SDK want to see in a PR description?**

According to the CLAUDE.md guide in the anthropic-sdk-csharp repository, a good description answers three questions:

1. What was wrong? A short before/after helps here.
2. What changed?
3. What gives confidence? This means the test that failed before the change and passes after it, plus any manual verification you did.

The guide also asks the description to call out two things explicitly: behaviour changes, and anything left unverified. If there is a part of the change you could not check, say so in the description.